**Q: All my old prompts end with "think step by step." Now that I use the thinking feature in the Claude API, should I keep that line? Some answers still feel shallow.**

Begin by leaving it out. Thinking, the reasoning Claude does ahead of its answer, already covers what that instruction was meant to trigger. For the shallow answers, work in this order. First raise effort, the setting for how many tokens Claude spends on the whole response, which includes how often and how deeply it thinks. After that, steer the thinking from your prompt. In short, start with no step-by-step line, reach for effort as the first fix, and turn to prompt steering second.